Retrieving, creating, updating, deleting and merging departments are five operations that an AI assistant connected to Workable has tools for. In that order, the tool names are `get_departments`, `create_department`, `update_department`, `delete_department` and `merge_department`. They appear in the tool list of the Workable plugin on the Claude marketplace, a hiring and HR plugin whose tools are provided by the Workable MCP server.